Repeating the same two settings for every tool made the request for a veterinary clinic's appointment-sorting agent long and easy to get wrong. The developer wanted to state the baseline once.

Claude Managed Agents (beta, header `anthropic-beta: managed-agents-2026-04-01`) provides `default_config` for this. It is an object inside the built-in agent toolset entry, `agent_toolset_20260401`, in the `tools` array of `POST /v1/agents`, and it holds the default settings for that toolset's tools:

```json
{
  "type": "agent_toolset_20260401",
  "default_config": { "enabled": true, "permission_policy": { "type": "auto" } },
  "configs": [
    { "name": "web_fetch", "enabled": false },
    { "name": "web_search", "enabled": false }
  ]
}
```

Here the baseline says that tools are enabled and follow the `auto` permission policy. Only the exceptions, the two web tools, appear in `configs`. Because `auto` lets a tool call pause for approval, the clinic's code needs a rule: reply `deny` if no person is watching the run, and never approve all paused calls with `allow`.